**The two limits on Claude Tag channel spend**

The organization-wide limit and the channel's own limit both apply to spend in a Slack channel where Claude Tag (Claude working in Slack, on Team and Enterprise plans) takes on work. Spend counts toward the two at once, and Claude Tag declines new work in the channel when either is reached. Group DM work is counted the same way, with the default limit for channels applying to each group DM.